**Missing data after moving to `anthropic` 1.x for Python: two diagnoses**

Some changes in version 1.x of the `anthropic` Python SDK show up as absent data. Two such cases follow.

**One of two header values never arrives**

*What you see:* the application sets `X-Label` and `x-label` with different values, and only one of them is sent.

*Cause:* 1.x treats header names as case-insensitive when it merges `default_headers`, `extra_headers`, `with_options(default_headers=...)` and `ANTHROPIC_CUSTOM_HEADERS`. The two spellings are one header, and the entry that comes later replaces the other. The rule also covers headers that the SDK sets itself.

*Remedy:* if both values were meant to be sent, put them in a single comma-joined value.

```python
headers = {"X-Label": "nightly,batch"}
```

**Bedrock invocation metrics stop appearing**

*What you see:* a service that streams from Amazon Bedrock recorded data from `amazon-bedrock-invocationMetrics` frames on 0.x, and it receives none on 1.x.

*Cause:* when streaming from Bedrock, 1.x skips event types that the SDK does not know, where 0.x yielded them. The `amazon-bedrock-invocationMetrics` frame is the only known event that this affects.

*Remedy:* it depends on what the code did with the frame. A branch that existed to filter those frames out has nothing left to catch and can be deleted. Code that consumed the metrics loses them on 1.x. The SDK asks users in that position to open an issue, and the loss should be raised with the project's owners as a decision that they need to make about the upgrade.